An unfinished proposal never delays a Model Context Protocol (MCP) specification release. The proposal, called a SEP, becomes a candidate for a later release, with no guarantee: how ready it is and what that cycle's scope covers decide whether it gets in. An accepted SEP stays accepted, except when it is redesigned so substantially that it needs reviewing again. One still undecided goes back into the SEP review queue with its status unchanged. These rules govern SEPs that miss soft freeze, the scope cutoff 2.5 months before release.